`agent.message` events might not cover everything the agent writes in a Claude Managed Agents session with async tools (beta). If the agent puts text in a response that also holds a script or a wait, that text might have no such event. A client that wants a report while scripts are open can send a message asking for one. The request raises the odds of a report without guaranteeing it.